Choosing where Claude Desktop sends inference, and with which models, was covered by the baseline MDM keys listed under v1.3036.0, dated 2026-04-16. The provider is selected with the enum `inferenceProvider`, and the list of models, whose entries may be strings or objects, goes in the array `inferenceModels`. A gateway's base URL and API key are the strings `inferenceGatewayBaseUrl` and `inferenceGatewayApiKey`. The organization UUID is the string `deploymentOrganizationUuid`.